**Waiting for a task result in the MCP Inspector's connection client**

Someone who starts a job as an MCP task from the shell may expect the prompt back at once. With the experimental `mcpdo` client, the command keeps waiting for the task to end, and what it prints is the final result. Should the server need an answer along the way, the task enters `input_required`, and the question follows the normal elicitation handling that `mcpdo` uses for all mid-call server questions. This is how the `--task` flag of `tools/call` behaves, a flag that applies to legacy servers only:

```bash
mcpdo @my-server tools/call --task start_job size:=large
```